"A new form of socialization between a human and an AI" is the goal Djay Lee gave for a set of AI companions that, unlike story characters, have no specific storytelling role. The companions draw on Claude's conversational abilities to engage in meaningful dialogue within appropriate boundaries, and different models are tested so that the exchanges feel natural, meaningful and safe. They form the companionship offering of WRTN, the consumer AI aggregator Lee co-founded, as described in Anthropic's case study.